Checking for a word with `subject.includes("urgent")` is one way to flag urgent mail, but Anthropic's Email Agent Demo steers Claude away from it. Hard-coded keyword lists are described there as brittle and prone to false positives, while AI classification is said to offer better accuracy and adaptability. That claim comes from the demo's listener-creator skill, which makes `context.callAgent()` the default for such decisions when Claude writes an email listener.